Is a baseline failure the app's fault, or did the judge or the answer key get it wrong? In the second case, each later round of `/claude-api hillclimb` on a Claude-powered app would pursue a repair for an error in measurement. To find out before round 1, pick a few of the cases that scored worst and compare what the model really produced with the judge's reasoning and the expected value. Confirming fair grading and correct ground truth on that small sample is the spot-check of grading on baseline failures.